**Q: Could someone show a full working shape for a prompt in a Python MCP server? I want one that reformats a document as Markdown.**

This prompt, named "format", takes a document id, builds its instructions with an f-string and returns one user message:

```python
from mcp.server.fastmcp.prompts import base

@mcp.prompt(
    name="format",
    description="Rewrites the contents of the document in Markdown format."
)
def format_document(
    doc_id: str = Field(description="Id of the document to format")
) -> list[base.Message]:
    prompt = f"""
Your goal is to reformat a document to be written with markdown syntax.

The id of the document you need to reformat is:

{doc_id}

Add in headers, bullet points, tables, etc as necessary.
Use the 'edit_document' tool to edit the document.
"""

    return [
        base.UserMessage(prompt)
    ]
```

The decorator supplies the name and description, `{doc_id}` is replaced with the supplied id, and `base.UserMessage` wraps the finished text in the list that the client receives.